# Design note: keeping Claude Code background sessions consistent across restarts

Claude Code's background sessions, managed from agent view (`claude agents`, research preview), depend on a supervisor that starts and restarts their processes and keeps a session list. Updates and outages disturb that arrangement, and v2.1.206 and v2.1.208 addressed four of the resulting problems.

**Starting the supervisor after an update.** An update can replace the binary of a process that is still running. Such a process used to be unable to start the supervisor until Claude Code was restarted. Version 2.1.208 let it start the supervisor from the installed `claude` launcher or from the newest version on disk.

**Direction of version changes.** Two rules cover mixed versions. Version 2.1.206 changed what happened after the supervisor restarted into a new version: the remaining idle sessions were restarted onto that version in the background, not a few per minute. Version 2.1.208 added the guard in the other direction, so that an older supervisor never restarts an idle session started by a newer version onto its own older binary.

**Deletions that stick.** A deleted row could return after a supervisor restart. In v2.1.206, deleting with `Ctrl+X` or `claude rm` began clearing the session from the supervisor's list as well, which stopped the row from reappearing.

**Replies during an outage.** Before v2.1.208, a reply lost while the background service was unreachable was discarded. That release saved any reply that couldn't be delivered, whether the service was unreachable or the send failed, and sent it as the session's next prompt when its process started again.